Localizing a mobile app means opening dozens of string files, and the translation agent doing it sometimes makes call after call without a word to the project manager.

The harness, meaning the code that runs the Claude Sonnet 5.5 tool loop, can prompt an update. It counts consecutive tool-calling steps that give the user neither text nor a progress update. After several in a row, five for example, it appends a one-turn reminder after the latest tool results, sent as a turn-scoped system message (in beta):

```text
The user hasn't heard from you in a while: say in a few words what you're doing, then continue.
```

The reminders need a limit. If the turn stays quiet after two or three, the harness should stop, because Claude Sonnet 5.5 can treat frequent harness text after tool results as a possible prompt injection.